**Calling Claude through Microsoft Foundry or Bedrock and hitting a refusal**

A refused request, one that ends with `stop_reason: "refusal"`, simply stops unless the developer has opted in to fallbacks. On the Claude API the opt-in is the beta `fallbacks` request parameter, which re-runs the request on another model inside the same call. A team on Microsoft Foundry, Amazon Bedrock or Vertex AI has no access to that parameter, and Anthropic's docs do not list it for Claude Platform on AWS. On all four, the work moves to the client side: register `BetaRefusalFallbackMiddleware` on the SDK client.